**Where do I accept the Enterprise Frontier Safeguards terms? I'm on Claude Platform on AWS.**

Open the Programs page in the Claude Console at platform.claude.com/settings/programs. Find the **Enterprise Frontier Safeguards** card and click **Accept terms**.

When that button isn't on the card, click **Open Verification Portal** on the same page, then click **Accept terms** inside the portal. The Verification Portal can ask you to confirm the program requirements before you accept.

You can skip all of this if your Anthropic account team has already granted your organization access to Enterprise Frontier Safeguards, which is in beta.